**Same settings, different messages on two laptops**

An IT support technician, Owen, is comparing two colleagues' machines that share one Claude Code settings file. The freshly updated laptop complains about `Write(docs/**)` and reports a "Malformed Tool(content) rule". The long-neglected laptop says nothing about `Write(docs/**)`, and it words the other problem differently.

Version history explains both differences:

- Before v2.1.210, Claude Code accepted `Write`, `NotebookEdit`, `MultiEdit` and `Glob` permission rules with a path and gave no warning. Later versions warn that such a rule "is not matched by file permission checks".
- Before v2.1.260, Claude Code reported a rule with unmatched parentheses as `Mismatched parentheses`.

Owen follows the current messages to repair the shared file. He changes `Write(docs/**)` to `Edit(docs/**)`, since `Edit` rules cover all file-editing tools, and supplies the missing parenthesis so that the other rule has the form `Tool(content)`.